Handoff day has come for a freelancer who built a class-booking assistant for a climbing gym on Claude Opus 5.5. The gym's part-time developer will inherit it, and the freelancer wants the README to answer three future questions without copying figures by hand: what the model costs, what its name means, and how long it stays around.

Three general Claude Platform reference pages under platform.claude.com/docs/en/about-claude/ match those questions:

- **Pricing** has the full price list, including batch discounts and prompt caching rates: https://platform.claude.com/docs/en/about-claude/pricing
- **Model IDs and versioning** explains how model IDs, aliases and pinned snapshots work: https://platform.claude.com/docs/en/about-claude/models/model-ids-and-versions
- **Model deprecations** gives lifecycle status and retirement commitments for every Claude model: https://platform.claude.com/docs/en/about-claude/model-deprecations

Above the links, the freelancer writes that the assistant uses `claude-opus-5-5` on the Claude API and that this is a legacy model.